A developer who wants both an explanation of where Claude API money goes and concrete edits to reduce it needs two outputs from a cost review. One describes the situation and the reasoning: assumptions, token breakdown, and the levers picked or passed over. The other is the set of modifications to the project. These two outputs, called "the cost profile and plan" and "the changes", are what the `/claude-api cost-optimize` workflow produces at its end.